The org-diversity invariant of the Model Context Protocol (MCP) Governance Working Group limits any single organisation to no more than 2 Leads. The group applies the rule when it selects a Lead, and it also keeps the rule in force for the whole of each term, not only on the day of selection. This is a structural rule added on top of the standard Working Group membership model.